Robotic-sounding AI output goes unused by sales reps, so tone became the deciding factor when one sales platform compared several leading models. "In sales, tone is everything," said its VP of Growth, Stewart White. He claimed that only Claude consistently wrote warm, empathetic, human-sounding text right out of the box. The company running that comparison was Attention, which adopted Claude (the Haiku, Sonnet and Opus models) for its product, as Anthropic's case study recounts.